**Questions and answers: DSARs, breaches and regulators in the privacy-legal profile**

These answers describe the practice profile template of the `privacy-legal` plugin in Anthropic's `claude-for-legal` repository.

**What does it record about data subject access requests (DSARs)?**
"DSAR process" lists the rough monthly volume, who handles requests, how the requester's identity is verified, the internal response SLA, and every place user data lives, such as the prod DB, analytics, support tickets and backups.

**Does it supply the legal deadline?**
The SLA field is an internal target. The template directs the team to research the applicable regulatory deadlines for each regime in its regulatory footprint and cite primary sources before committing.

**Does a DSAR response letter get a work-product header?**
It does not. DSAR response letters, regulator responses and client communications face outward, so the header is omitted, and users should confirm the right marking for their jurisdiction and matter before sending. Internal work such as triage outputs is headed `PRIVILEGED & CONFIDENTIAL — ATTORNEY WORK PRODUCT — PREPARED AT THE DIRECTION OF COUNSEL` for lawyers and `RESEARCH NOTES — NOT LEGAL ADVICE — REVIEW WITH A LICENSED ATTORNEY BEFORE ACTING` for non-lawyers.

**Who is told about a suspected breach or a regulator's approach?**
A suspected breach always goes immediately to Security, the user and the general counsel (GC). Regulator contact always goes immediately to the GC and the user.

**What happens if Slack is unavailable?**
Breach and triage notifications arrive inline instead of being posted. The other two tracked integrations have fallbacks as well. Lacking Drive / SharePoint storage, outputs are saved locally and the policy-monitor drift sweep is limited to direct-query mode. Lacking scheduled tasks, that sweep runs only on demand. `/privacy-legal:cold-start-interview --check-integrations` re-checks their status.